A shared grammar pipeline explains why `strict: true` on a tool is handled like a response schema on Claude Platform. In both cases only the JSON schema is cached, for at most 24 hours counted from its last use, while prompts and Claude's outputs are not stored. These are the terms of the qualified Zero Data Retention (ZDR) eligibility of structured outputs, under which Covered Models are subject to restrictions.